Two steps in a pet-adoption form filler seem impossible out of the box: Claude is never offered a way to attach a photo or to run a script. The developer assumes the setup is broken and plans to switch on both.

The setup is working as designed. The browser use tool on the Claude API ships with `file_upload` and `javascript_exec` disabled, because each one widens what a manipulated webpage could make Claude do. A member should be enabled only when two conditions hold: the executor (the application's own browser automation) implements it, and the task needs it. Attaching a photo needs uploads and no scripting, so only one switch changes:

```json
{
  "type": "browser_toolset_20260801",
  "configs": { "file_upload": { "enabled": true } }
}
```

The executor must also confine uploads to a dedicated, allowlisted directory holding only the task's files.